**Q: Our proxy drops long-lived HTTP connections. Will that break async tools on the Claude Messages API during a multi-minute wait?**

The wait itself gives the proxy nothing to drop, because no Messages API request is open during it. With async tools, you answer a slow call with a `tool_result` that has `status: "running"`. When Claude has nothing else to do or say, its response contains a call to the wait tool, `wait`, and that request is finished.

Your application then leaves the `wait` call unanswered until the slow tool finishes. For a 4-minute test run, those 4 minutes pass between two requests. When the tests are done, you make a new request that holds a result for `wait` and the test run's real result.